To pick which manual pages accompany a question, a 3D printer vendor's developer maintains a long hand-written table of keywords. Whenever nothing matches, his code falls back to sending Claude the entire manual. He wants the selection to follow from the customer's question.

Retrieval Augmented Generation (RAG) fits a Claude support chatbot like this one. The method relies on an embedding model, which converts information into vector representations. Voyage AI by MongoDB is one provider of such models.

He converts the manual content into vectors with the embedding model. For each incoming query, the application then retrieves the relevant information dynamically and places it in the prompt sent to the Claude API, instead of including all possible context in every prompt. The result is a more scalable and responsive system. Anthropic's RAG recipe gives a worked example at https://platform.claude.com/cookbook/capabilities-retrieval-augmented-generation-guide.